How long a Managed Agents session has existed and how long it has been working are measured separately in the beta Claude API. Seconds elapsed since creation are given by `stats.duration_seconds`, which stops advancing at the final update once the session is terminated. Seconds accumulated in the `running` status, where the agent is actively executing, are given by `stats.active_seconds`; time spent idle, such as waiting for a user message, is left out of that figure.